Before approving a model swap, the owner of a wedding-planning assistant wants a one-screen summary of what differs between Claude Opus 4.7, now legacy, and its suggested migration target, Claude Opus 5.6. Her developer fears that long vendor threads might stop fitting.

| | Claude Opus 4.7 | Claude Opus 5.6 |
| :-- | :-- | :-- |
| Context window | 1M tokens | 1M tokens |
| Max output (synchronous Messages API) | 128K | 128K |
| Input / output per million tokens | $5 / $25 | $4 / $20 |
| Thinking | Adaptive | Adaptive (always on) |
| Default effort on the Claude API | `high` | `medium` |
| Reliable knowledge cutoff | Jan 2026 | Oct 2026 |

The size limits match, and the price drops. Adaptive thinking lets the model decide how much to think, steered by the effort parameter. Requests that never set effort move from `high` to `medium` after the swap, so the developer should test those.